An app marketer selected twenty projects to bring over from claude.ai/design, went to a meeting, and closed the results without reading them. Only seventeen arrived in Claude.

When several standalone Claude Design projects move at once, those with files in the way stay behind and the rest move. The results list them under "Can move without some files." With the results closed, he looks for the notice about projects that didn't move, which appears on the Artifacts page in Claude and on the standalone version's home page with a button such as "Review 3 projects." To keep the files, he opens each project in the standalone version and fixes them first, which requires a paid plan. Otherwise he checks which projects are selected and clicks "Move without those files." Files left behind can't be moved later.